**Prefix check failures: proxies, libraries, and suspicions**

The prefix check in Claude's preserved thinking (on models such as `claude-opus-5-6`) verifies that the content before a thinking block hasn't changed since Claude produced it. If someone else's proxy or library sits between your code and the Claude API, diagnose a failure by comparing what it sends with what you sent. If you only suspect failures and aren't using Claude Code, capture the request bodies of one conversation that includes a compaction or a tool change. Then compare each body with the previous one, leaving its new turns out of the comparison.